Before meeting a client, a sales or business development team needs to understand how the prospect's business works, know which priorities its leaders are stating in public, and spot where the team's own offering meets the prospect's needs. S&P Global's partner-built plugin, kept in the anthropics/financial-services repository on GitHub, has a briefing document designed for that preparation. It is the Sales / Business Development tear sheet, one audience type of the plugin's tear-sheet skill, defined in `plugins/partner-built/spglobal/skills/tear-sheet/references/sales-bd.md`.